**Q: How do I tell whether my AWS account is one that blocks Anthropic from reaching an EFS storage bucket?**

It depends on how the account was created. For customer-owned storage in Enterprise Frontier Safeguards (EFS, in beta), an account created with **Sign up for AWS (new)** needs an exception for Anthropic. AWS manages that organization's policies, and they include a resource control policy (RCP) named `ManagedAccountResourceControlPolicy`, with the statement `DenyAnyoneOutsideMyOrgAndAWS`. Read "Managed policies for your organization" in AWS's documentation before you try to change it.

For any other account, ask the team that manages your AWS organization's policies whether an RCP denies AWS STS actions to principals outside the organization. If none does, no change is needed, and you can go on to create the bucket and its KMS key.